**Q: I keep seeing "Agent Skills" mentioned. Is that a model, an app, or something else?**

It is neither a model nor an app. Agent Skills is a format: a lightweight, open, standardized way to give AI agents new capabilities and expertise. The format extends an agent with two kinds of material, specialized knowledge and workflows. In practice, a skill is a folder with a `SKILL.md` file that carries metadata and instructions for performing a specific task. Because the format is standardized, skill authors and agent products share one way of describing what a skill is and what it tells the agent to do.